Presentation tools, in the Managed Agents deployment of the shopping agent from Anthropic's commerce-agents repository, are custom tools that the host app executes. There are 7 of them: `present_products`, `present_comparison`, `present_plan`, `present_guide`, `present_order_status`, `checkout` and `present_suggestions`. A call to any of them reaches the app as an `agent.custom_tool_use` event, which the app renders and answers with a `user.custom_tool_result`.